**I put my Compliance Access Key in a config file next to `axt-verify`, but how do I point the tool at it? Also, which Go version do I need?**

You can't point it at a file, and no flag accepts the key either. `axt-verify`, Anthropic's verifier for the Access Transparency transparency log (in beta), takes the Compliance Access Key from one place only: the `ANTHROPIC_COMPLIANCE_ACCESS_KEY` environment variable. Set that variable in the environment of whatever process launches the binary.

Installation requires Go 1.27 or newer:

```bash
go install github.com/anthropics/axt-verify/cmd/axt-verify@latest

export ANTHROPIC_COMPLIANCE_ACCESS_KEY="<your Compliance Access Key>"
```